The first risk detection check in self-hosted Claude Managed Agents reviews agent sessions from the last 28 days. Risk detection is the feature that reviews sessions by calling Claude Haiku 5.5, so the usage counted for this first check comes from the sessions in that 28-day window. Checks after it are scoped differently: they run daily and review sessions that are new or changed since the previous check.